Claude Managed Agents runs Claude as an autonomous agent. Working with it follows three steps: define an agent, start a session, and then exchange events with the agent as it does its work. The product comes as a hosted service that Anthropic runs and as self-hosted Managed Agents, which you run. Prior use of the hosted service is not a prerequisite for the self-hosted option.